**Upgrading to Claude API `2026-10-21`. Some of our saved conversations have a document attached to Claude's own turn, and we replay them. Problem?**

Yes, those replays will fail. Version `2026-10-21` changed the Messages API so that a request placing a `document` block directly in an `assistant` message returns a 400 error. An `assistant` message is a turn on Claude's side of the conversation, which is exactly where your saved histories put the document.

Before you send `anthropic-version: 2026-10-21`, go through the stored conversations and find every `assistant` message that directly contains a `document` block. Those messages have to be changed so the block is no longer there. Update the code that builds the histories too, or new conversations will carry the same structure and hit the same 400 error.